To fetch one Plugin from a shell, a Claude Enterprise organization puts the Plugin's ID at the end of the URL, sends its key as a bearer token in the `Authorization` header, and sets `anthropic-version`, which is required whenever the `anthropic-beta: ce-plugins-2026-09-01` header is omitted.

```bash
curl https://api.anthropic.com/v1/organizations/plugins/$PLUGIN_ID \
    -H 'anthropic-version: 2026-10-21' \
    -H "Authorization: Bearer $ANTHROPIC_API_KEY"
```

This command calls Get Plugin in the Claude Plugins API, which organizations with HIPAA readiness enabled cannot use.